Cloud admins who are asked to help link an account for Claude usage often want to know what Anthropic obtains and whether it can be taken back. The access is read access, it varies with the cloud provider (AWS, Google Cloud, or Microsoft Azure), and your organization is able to remove it at a later point. It is handed over during the setup of a linked cloud account, at the point where you grant verification access.